**Acceptance, tokens, seconds: nothing else is read**

Three readings come from roughly twenty Claude API requests spread across a workload's task types: whether the API accepts a given model, effort and thinking combination, the tokens used, and the seconds taken. Those readings price every candidate in a measured latency search once the current setup has had its baseline run and has a measured cost per request of its own. Earlier than that, only an estimated range exists, drawn from token counts in logs or code. Both pricing phases rest on the Models Overview and Pricing documentation, fetched first.